**Q: Does Claude Desktop tell Claude what time zone I'm in, and who gets to switch that off, me or my admin?**

Either of you could, in third-party (3P) deployments. Claude Desktop v20.10192.0 (2026-12-29) added the administrator setting `locationMetadataEnabled`. When an administrator set it to `false`, Claude wasn't told a user's time zone. When it wasn't `false`, the choice belonged to each user, who could turn the sharing off in Settings > Privacy.

One exception applied: in sessions on the user's computer, Claude could still read the computer's clock. The setting controlled whether Claude was told the time zone, and it didn't block access to that clock.